**I chatted with Claude in Slack yesterday and assumed it would sync to the web app. It's not in my recents. Did I lose it?**

It isn't missing because of an error; the two just don't sync. Claude Tag, the beta Slack integration on Team and Enterprise plans, keeps its conversation history apart from the Claude web app. Anything you start in Slack won't appear in your Claude chat history at claude.ai/recents, so look for yesterday's exchange in Slack. The separation goes both ways: a conversation you begin in the Claude web app can't be opened from Slack. Each platform has its own history, so return to wherever you started a conversation to find it again.